Footnote links are broken across a small publisher's e-book backlist. The fix means finding the chapter files, searching them for bad references, correcting the markup, and running a validation script. The production developer expects to write a tool for each of those steps.

Claude Managed Agents, in beta, already gives Claude built-in tools for work inside the sandbox where a session runs. File operations cover read, write, edit, glob, and grep on sandbox files. Bash runs shell commands in the same sandbox.

The job maps onto them directly: glob locates the chapter files, grep finds the broken references, read and edit repair them, write produces a report, and Bash runs the validator. The developer includes the tools when defining the agent, starts a session in a cloud or self-hosted sandbox, and sends the task as a user message event.